Claude for Legal is a collection of reference agents, skills and data connectors for legal workflows, published by Anthropic in the GitHub repository anthropics/claude-for-legal. Its QUICKSTART.md lists the contents as 12 practice-area plugins, 5 managed-agent cookbooks and 16+ connectors. The repository divides its documentation between two files: QUICKSTART.md is billed as a 60-second guide to getting the plugins installed, and README.md serves as the full reference.